**Q: As an IT admin, what Claude Code controls do I have over providers and organizations on a given machine?**

Three managed-only settings in the authentication and providers group are relevant:

- `allowedProviders` limits which API providers a machine may use.
- `allowedAdminConsoleOrgUUIDs` lists the Enterprise Admin Console organizations whose settings a machine accepts.
- `allowNestedModelAccessUnderForceLogin` allows the `--nested-model-access` flag on a self-hosted runner host that restricts login.

Managed-only means these keys go in the settings your organization deploys, not in the user, project, or local settings files that developers edit. The first two narrow what a machine uses or accepts, while the third grants a permission on that specific kind of runner host.